Firmware for a talking desk toy reads Claude's live reply from a raw HTTP connection, one line at a time. Its engineer is sketching a small state machine and needs to know which pieces arrive and in what sequence.

With `"stream": true` in the body, the Claude Messages API answers in Server-Sent Events (SSE). Every event is an `event:` line giving its name, followed by a `data:` line of JSON whose `type` repeats that name:

```
event: content_block_stop
data: {"type":"content_block_stop","index":0}
```

For a text response, the events come in this order:

1. `message_start`
2. `content_block_start`
3. `content_block_delta`
4. `content_block_stop`
5. `message_delta`
6. `message_stop`

Since the name on the `event:` line and the `type` in the JSON match, the state machine can switch on either one.